While reviewing a colleague's draft skill for Claude, a support team lead finds the full refund policy table twice: once in the main instructions and again in a separate document in the same folder. He asks which copy should go.

The skill-creator guide in the plugin-dev plugin (anthropics/claude-plugins-official) says information should live in either `SKILL.md` or the references files, not both. `SKILL.md`, the skill's required file, keeps only essential procedural instructions and workflow guidance. Detailed reference material, schemas and examples move to files in `references/`, unless the information is truly core to the skill.

The guide's reason is that this keeps `SKILL.md` lean while leaving the information discoverable without hogging the context window. Unless the table is core to the skill, the lead keeps it in a file such as `references/policies.md` and removes the copy from `SKILL.md`.